"Public projects" is a Claude Enterprise setting for sharing projects, the workspaces with their own persistent context and files. Turning it off makes every public project private, so anyone who wasn't added to a project loses access to it, and no one can make a new project public. Sharing with named people or groups continues. Sharing a project with a group is in beta, so the granularity available may differ from one organization to another.